The Production Lens Audit, an exercise from Claude Academy's AI Fluency for Creative Work course, tests one specific AI tool against one specific project. After the project has been split into stages with their Time, Effort and Resources named, you go through it stage by stage and map four effects of the tool: what it lowers, what it raises, what it shifts and what it introduces.